**`advisory`, `reuse`, `findings`, and `use`**

These four keys can appear on a rule in the Claude Approvals policy file, `.claude/approvals.yml`. `advisory` is a list of classifiers to run without making a rule depend on their answers. `reuse` is a condition or a map, and it sets which earlier approvals and classifier answers still count after a push that changes the diff. `findings` is a map that sets who may close a classifier's finding. `use` is a list of `"@name"` items, each naming a local (a reusable value from the top-level `locals` map) whose keys are copied into the rule.